The `InstantCompactingChatSession` constructor in the Claude Cookbook's Python recipe "Session memory compaction" accepts a `system_message` and three token thresholds that govern when the session memory (a background summary of the conversation) is created, updated and swapped in. `system_message` defaults to "You are a helpful assistant". The demo's threshold defaults are 12000 for `context_limit`, 7500 for `min_tokens_to_init` and 2000 for `min_tokens_between_updates`.

```python
def __init__(
    self,
    system_message="You are a helpful assistant",
    context_limit: int = 12000,
    min_tokens_to_init: int = 7500,
    min_tokens_between_updates: int = 2000,
):
```